Thinking block clearing removes a thinking block that would otherwise remain in context on the Claude API. Once a tool use cycle finishes and a new `user` turn is added, that cycle's thinking block is no longer required. Models that keep previous thinking blocks, such as Claude Opus 4.5 and Claude Sonnet 4.6, retain it unless it is cleared. On models that strip previous thinking blocks, such as Claude Haiku 4.5, the API drops it automatically when it is passed back.